**`mcpdo events/poll`**

`mcpdo events/poll <name> [key:=value…]` performs exactly one poll of an MCP event type. The name and arguments can also be given with `--event-name` and `--event-arg`. It prints the occurrences and a `cursor`, which you pass back through `--cursor` on the next poll.

```bash
mcpdo @my-server events/poll deploy.completed region:=us-west1 --cursor cur_3
```

With no `--cursor`, the poll starts from now. The command belongs to `mcpdo`, the experimental MCP Inspector client, and requires a modern connection (2026-07-28 or later) to a server advertising the Events extension.